**Two possible outcomes of a claude.ai save**

An administrator saves a new version of an unpinned organization-owned plugin in claude.ai while Claude Enterprise content scanning is on. Either members get it at once, or it is kept in storage while the served version stays as it was, leaving `served_version_id` and `latest_version_id` with different values in the Plugins API. Git synchronizations have the same two outcomes. The hold can also affect member-owned plugins, and claude.ai saves on pinned plugins. A version held this way until its content scan is said to wait.